An app that creates, fetches, changes and removes Zoom meetings calls endpoints that each have a granular OAuth scope of their own. In the Zoom plugin for Claude, the scopes reference assigns `meeting:write:meeting` to creating, `meeting:read:meeting` to getting, `meeting:update:meeting` to updating and `meeting:delete:meeting` to deleting a meeting. Listing meetings falls under `meeting:read:list_meetings`, while updating meeting status falls under `meeting:update:status`. All six names come in three listed forms: unsuffixed, `:admin` and `:master`.